Yuki administers a team's Claude API setup and is writing a Go helper with two commands for a tunnel: show its current token, and swap that token for another. Her first draft assumes that showing a value must be a GET request.

Both operations are POST requests, and the Anthropic Go SDK (anthropic-sdk-go) has a beta method for each. `client.Beta.Tunnels.RevealToken` calls POST /v1/tunnels/{tunnel_id}/reveal_token to reveal the token. `client.Beta.Tunnels.RotateToken` calls POST /v1/tunnels/{tunnel_id}/rotate_token to rotate it. Each takes the tunnel ID and its own params struct. The result type is `*anthropic.BetaTunnelToken` in both cases, which differs from the `*anthropic.BetaTunnel` that `client.Beta.Tunnels.Get` returns.

```go
// client is an existing SDK client
token, err := client.Beta.Tunnels.RevealToken(ctx, tunnelID, anthropic.BetaTunnelRevealTokenParams{})
rotated, err := client.Beta.Tunnels.RotateToken(ctx, tunnelID, anthropic.BetaTunnelRotateTokenParams{})
```